`not_found_error` (HTTP 404) is what the Claude API returns for Claude Mythos models when 30-day data retention is required and the organization's legacy zero data retention (Legacy ZDR) arrangement does not cover the model. Other models with the retention requirement return a 400 `invalid_request_error` in that situation. The 404 is ambiguous, since missing access to the model can produce it too. Ask the account team to confirm access first, and turn on retention only after that.